**Running regression replays from a separate test account**

*Production conversations with Claude Fable 5.2 get logged, thinking blocks included. QA wants to resend them from its own account. The JSON is identical, so the model should see identical input, yes?*

Identical JSON isn't sufficient. A Claude Fable 5.2 thinking block is tied to the account that produced it, and the API drops blocks that came from another account. If the QA account has no link to production, those replays run without the stored reasoning. To keep the thinking blocks in play, send each saved conversation through the account that originally generated it, or through an account linked to that one. For logs that mix several accounts, pick the account conversation by conversation.